The beta of tags on chats and sessions, which Anthropic announced on December 11, 2026, is available to eligible organizations on Claude Enterprise. It covers three kinds of work: chats, Claude Code sessions, and Cowork tasks. In an eligible organization where the feature has been turned on, users can tag that work with a cost code so admins can see its spend by tag.